**Picking up a turn the server paused**

A turn that the server paused in the beta Claude Messages API is finished by a second request from the client. That request repeats the original, appends an `assistant` message holding the content of the paused response as the last entry of `messages`, and does one of two things about resumption: it passes the token along, or it turns `resumption` off. A token is passed like this:

```json
"resumption": {"type": "enabled", "token": "..."}
```

The response that calls for this handling has `stop_details` with `type` equal to `pause_turn`.